**Worked example: following a Managed Agents session event by event in Java**

Suppose a Java program has opened the event stream of a Claude Managed Agents session (Anthropic Java SDK, `client.beta()` API) and asked the agent to summarize a repository's README. The sequence below is illustrative and shows how the loop classifies each event. The pattern is to test with an `isX()` method and then, where details are needed, convert with an accessor such as `asAgentMessage()`.

**An agent message arrives.** `isAgentMessage()` is true, and the text blocks are printed:

```java
event.asAgentMessage().content().forEach(block -> block.text().ifPresent(textBlock -> System.out.print(textBlock.text())));
```

**A tool call arrives.** `isAgentToolUse()` matches, and `asAgentToolUse()` exposes the tool's `name()` for logging. The program checks whether the evaluated permission is `ASK`, which marks a call awaiting the client's decision, and answers with a tool confirmation event if so. A call that matches `isAgentMcpToolUse()` gets the same check through `asAgentMcpToolUse()` and the same type of confirmation.

**The session goes idle with `requires_action`.** `isSessionStatusIdle()` matches, but this stop reason says that the session is waiting on the client, so the loop continues:

```java
if (!event.asSessionStatusIdle().stopReason().isRequiresAction()) break;
```

**The session goes idle with another stop reason.** That same line now breaks out of the loop.

Two further tests complete the set: `isSessionError()`, after which the program keeps streaming, and `isSessionStatusTerminated()`, which ends the loop.